**Q: Bedrock inference hosts are open for our region, but AWS sign-in inside Claude Desktop on 3P doesn't complete. Which hosts handle login?**

In-app AWS sign-in for Amazon Bedrock in Claude Desktop on third-party (3P) uses two IAM Identity Center hosts for sign-in and token refresh: `portal.sso.<sso-region>.amazonaws.com` and `oidc.<sso-region>.amazonaws.com`. Named profiles that use IAM Identity Center need the same pair.

Look closely at the region. `<sso-region>` is the value of `inferenceBedrockSsoRegion`, or the profile's `sso_region`, and it can differ from the inference region. Rules written with the inference region would then name the wrong hosts.

Two more hosts, `sts.amazonaws.com` and `sts.<region>.amazonaws.com`, handle STS token exchange and are needed for profile auth only.